Rafael is writing a helper for the Anthropic SDK for Python and has typed out, by hand, the variants of a generated type that his code handles. It works today, but he worries about what happens when the API gains another variant.

The CLAUDE.md guide of the anthropic-sdk-python repository requires a tripwire test for anything hand-listed from generated code. A tripwire test compares the hand-written list with the generated type it came from and fails when the spec changes one without the other. The requirement covers:

- the fields an accumulator folds
- the union members a tuple tracks
- the literals a map covers

The guide gives the reason: without a tripwire, a new field or variant is dropped silently. Rafael's tuple of union members falls under the second item, so his pull request includes a test that compares it with the generated union.